**`await runner` after compacting on the last turn (Anthropic TypeScript SDK)**

`await runner` and `runner.done()` on a beta tool runner can resolve to a compaction response. This happens when `compactBeforeNextTurn()` (which needs the `compact-2026-09-04` beta) was called during the final turn: the runner compacts the conversation into a summary and then stops. Provided a summary comes back, the compaction response is the last message the runner receives, and it can be recognized by `stop_reason: 'compaction'`.

```ts
const last = await runner;
if (last.stop_reason === 'compaction') {
  console.log(last.content);
}
```